**Q: How do I keep an unattended Claude Code GitHub Action job from looping forever or having more access than it needs?**

Tune it with `claude_args`, the input of `anthropics/claude-code-action@v1` that takes a string of CLI arguments and passes them straight through to Claude Code. Three settings matter:

- **Turn cap.** `--max-turns 5` puts a hard cap on the agent loop.
- **Permission mode.** An unattended job should not stop and ask, because no one is there to answer.
- **Allowed tools.** Give the job exactly what it needs and nothing more. For a report, that means read-only.

A report job might combine the cap with two listing tools:

```yaml
claude_args: |
  --max-turns 5 --allowedTools "mcp__github__list_commits,mcp__github__list_issues"
```